The spreadsheet that Helen keeps for her marketing team's rebrand is a wall of plain text. Teammates type status words inconsistently, nobody can see progress quickly, and she has to hunt through email to learn why a task slipped.

Claude in Claude.ai can build an Excel status tracker from her connected tools, and Helen can request the spreadsheet features by name:

```
Create an Excel tracker and include these features: visual status indicators, cell comments with context from sources (so I can hover and see the details), dropdown menus for status and priority (to make updates easy), and data bars showing progress visually.
```

Cell comments hold the context behind an entry and show it on hover. Dropdown menus make status and priority easy to update, and data bars display progress. She can add that the tracker should make it obvious at a glance where the problems are and who needs help.